Looking back through his terminal history, a freelance developer named Tomás notices his API key sitting in plain text on dozens of lines. He has been typing it as a command-line argument each time he runs the Anthropic CLI (`ant`), and he would like to hand the key over some other way.

Version 1.27.0 of `ant`, released on 2026-08-26, added two flags for this: `--api-key-stdin` for an API key and `--auth-token-stdin` for an auth token. Both supply the credential through standard input (stdin) instead of the argument list. The same release deprecated the flags that pass credentials as command-line arguments, known as argv. Tomás should run version 1.27.0 or later and change his commands and scripts to use `--api-key-stdin`, or `--auth-token-stdin` wherever he authenticates with a token.